**Strange one: our Security posture pass count went up overnight and nobody touched a setting. How is that possible?**

One explanation is that someone accepted a risk. In claude.ai Security posture, a person can attest (record a statement) that a control is not in place in two ways, and the choice changes the result. `accepted_risk` says that the organization accepts the risk, and it counts as `passed` on an automatic or manual control for as long as it is in effect. `control_failed` says only that the control is not in place, and it gives `failed`.

So a control can move to `passed` while it is still not in place. The Compliance API Activity Feed records an activity when someone attests to a control or changes an attestation, which lets you see whether that happened and who did it.